**Is there a command-line tool for the Claude API, or do I have to write a script for every small call?**

There is one. The Anthropic CLI is invoked as `ant`, and it exposes every Claude API resource as a subcommand. Because the coverage is the full set of resources, you can reach any of them from a terminal without first writing a program against one of the SDKs. Commands you will come across include `ant apply`, which works with resources kept as version-controlled files, and `ant beta:sessions connect`, an interactive session viewer. The CLI quickstart on platform.claude.com covers installation, authentication, the command structure and sending a first request.